# Troubleshooting a `400` error from a session on self-hosted Claude Managed Agents

**Symptom:** A request to a session on your self-hosted Claude Managed Agents server returns `400`, although the client was written correctly for the hosted service. Look at what the request contained and match it to a cause below.

## The request carried a tool confirmation plus something else

A `user.tool_confirmation` event has to travel alone. Pairing it with a second confirmation, a message, or a tool result is rejected. If a user approves three tools, send three requests. Sessions with async tools are exempt from this limit, so in those sessions look for another cause.

## The request was valid, but the agent is paused

Self-hosted servers allow an agent to be paused. During a pause, messages, tool confirmations, and new sessions for that agent all fail with `400`. To check, read the `status` of one of the agent's open sessions (`Status` in C# and Go). It is normally a string and becomes an object while the agent is paused.

## The request updated session metadata

Some servers forward session metadata keys in order to get short-lived gateway tokens. On such a server, a forwarded key is fixed once the session exists: an update that adds, changes, or removes one is rejected. Move those keys into the request that creates the session.

## The request defined a session outcome

Session outcomes are a hosted feature that self-hosted servers don't offer. Remove the definition and put the task description in a `user.message` event.

Of these four causes, the pause is the only one in which the request itself is fine. The other three require the client to send something different, so repeating the same request will fail again.